# Reading the ping test for Claude Managed Agents sandboxes

In self-hosted Claude Managed Agents on Kubernetes, `closed` egress mode blocks a sandbox pod's internet access, yet data can still leave it. Checking that pings are blocked is one of the steps to finish before agents do real work.

**Which pods qualify?** Choose two that are running and in which no session has run a command. `kubectl -n cma get pods -l anthropic.com/role=sandbox -o wide` lists sandboxes and their addresses. To get fresh ones, open two sessions of a tool-less agent and message both.

**What is the test?**

```bash
kubectl -n cma exec <first-pod-name> -c worker -- ping -c 2 -W 2 <second-pod-address>
```

**How is the result read?**

| Result | Conclusion | Next step |
| --- | --- | --- |
| `100% packet loss` | Pings are blocked | None |
| An answer | Pings get through | Add the rules below |
| Any other error | Nothing is proved | Fix the error and rerun |

**What blocks pings?** Two rules drop echo requests, one for IPv4 and one for IPv6:

```bash
iptables -w -t mangle -I PREROUTING 1 -i veth+ -p icmp --icmp-type echo-request -j DROP
ip6tables -w -t mangle -I PREROUTING 1 -i veth+ -p ipv6-icmp --icmpv6-type echo-request -j DROP
```

**Does `veth+` fit every node?** No. Look at `ip link` and change `veth` to the prefix that the pods' interfaces use. Where those interfaces have a `master`, as with `cni0` on k3s, write the master's name where `veth+` stands.

**Where and when do the rules run?** Every sandbox node needs them now and at each boot. Afterward, ping again and expect `100% packet loss`.